Priya administers her company's Anthropic organization. A contractor finished a three-month project last Friday, and she wants to take him out of the workspace his team used, from a script she already runs for offboarding.

The Claude API has an endpoint for this: Delete Workspace Member. It removes one user's membership in one workspace. The HTTP method is `DELETE`, and the path names both the workspace and the person:

```
DELETE /v1/organizations/workspaces/{workspace_id}/members/{user_id}
```

Priya puts the project workspace's ID in place of `{workspace_id}` and the contractor's user ID in place of `{user_id}`, then sends the request to `https://api.anthropic.com`. Because the path holds a single workspace ID and a single user ID, each call targets exactly one membership. A 200 response with `type` set to `"workspace_member_deleted"` confirms the removal.